A finance partner is asked to approve an agent that runs unattended each weekday. She sees the number 500 next to "USD" in its configuration and asks whether each morning could cost five hundred dollars.

The cap is five dollars. The daily-brief quickstart in the `anthropics/claude-quickstarts` repository, a Claude Managed Agents scheduled deployment, limits spending in the frontmatter of `agents/daily-brief/deployment.md`:

```yaml
budget:
  type: limit
  max_list_cost:
    amount: "500" # a string, in cents: "500" is $5.00 per run
    currency: USD
```

The `budget` has `type: limit` and a `max_list_cost` made of an `amount` and a `currency`. Two details matter when reading or editing it. The amount is expressed in cents, so "500" is $5.00. It is also a string, written in quotation marks. In this deployment the $5.00 cap is per run.